**Q: When I run `/autofix-pr` in Claude Code, what mode does the cloud session it starts use? I expected to pick one.**

As of Claude Code 2.1.359 (January 5, 2027), the cloud session started by `/autofix-pr` opens in auto mode. That release changed the command so that auto mode is the starting point for the session it creates. The one exception is when auto mode is turned off: in that case `/autofix-pr` does not start its cloud session in auto mode. If the behavior you see doesn't match this, check which version you have installed:

```
claude --version
```

The change was listed for version 2.1.359.